**Splitting Claude Code cost by the subsystem that sent the request**

Spending reported in `claude_code.cost.usage`, Claude Code's OpenTelemetry cost metric, can be divided into five categories. Three are labeled `"main"`, `"subagent"`, and `"auxiliary"`. A mod's `$.model.complete` calls are labeled `"plugin_model_complete"`, and its `$.model.classify` calls `"plugin_model_classify"`. Counting of these mod calls begins with v2.1.324, which can make totals higher once you upgrade. All five labels are values of the `query_source` attribute.